One Cloud Functions job writes ski-resort snow reports with the Claude API, and it runs as one Google service account. Its author needs to tell Anthropic which caller to trust and is unsure whether to give the start of the account's ID or the whole thing.

The whole thing. Under Workload Identity Federation (WIF), a federation rule defines which Google identity tokens Anthropic exchanges for Claude API access tokens. For Google tokens, the service account's complete numeric unique ID belongs in `claims.sub`, which gives an exact match:

```json
"match": {
  "audience": "https://api.anthropic.com",
  "claims": {
    "sub": "104892101234567890123",
    "email": "inference-worker@my-project.iam.gserviceaccount.com"
  }
}
```

Never use `subject_prefix` for Google tokens. Google's `sub` value is an opaque number without a stable prefix, and a trailing `*` would admit arbitrary service accounts from any Google Cloud project.